Outcomes are the "definition of done" loop in Claude Managed Agents: they raise a session, one running agent instance, from a conversation to graded work. The client sends a `user.define_outcome` event after creating the session, and the agent starts immediately without a separate `user.message`. Alternatively, the event can be passed as the one `user.define_outcome` in the session's `initial_events`, which creates and starts the session in a single call. The event has three fields: `description` states the task, `rubric` is required, and `max_iterations` is optional with a default of 3 and a maximum of 20.